**What does `enforcement` mean in the response from Claude's IP allowlist endpoint? I see a nested `admin_access` too.**

It reports the state of the allowlist. In the IP allowlist Admin API (beta), an allowlist that's off gives `"enforcement": { "type": "disabled" }`. One that's on looks like this:

```json
"enforcement": {
  "type": "enabled",
  "admin_access": { "type": "any_address" }
}
```

`admin_access` shows where the people who manage the allowlist, such as admins or owners, can open the settings page to fix a bad write. `any_address` means from any address, if the page is available to your organization; test that from outside the list before relying on it. `listed_addresses_only` means only from an address on the list. Check this value before your first write.